The "endpoint not found" message that Claude Code shows in `/mcp` when an HTTP MCP (Model Context Protocol) server returns a `404` has changed across versions. From v2.1.219 it reads `MCP endpoint not found at <origin>. Check the URL in your MCP config.` and names only the URL's origin. Before v2.1.219, the message included the URL's path as well as the origin. Before v2.1.191, a `404` produced a generic `Error POSTing to endpoint` message that contained no URL at all.